**Q: When is a Ralph loop the right tool, and when should I skip it?**

The README for the Ralph Loop plugin, which repeatedly feeds Claude Code the same prompt until a task is complete, lists four good fits. They are well-defined tasks with clear success criteria, tasks requiring iteration and refinement such as getting tests to pass, greenfield projects where you can walk away, and tasks with automatic verification such as tests or linters.

It also lists four poor fits: tasks requiring human judgment or design decisions, one-shot operations, tasks with unclear success criteria, and production debugging. For production debugging, the README says to use targeted debugging instead.